**`/` and `!` at the start of a Claude Code prompt**

`/` and `!` are quick commands that take effect as the first character of the Claude Code prompt. `/` at the start invokes a command or a skill. `!` at the start enters shell mode, in which Claude Code runs a command directly, adds its output to the session, and has Claude respond to that output.